# Questions and Answers: Zod, Types and Tool Results in MCP TypeScript SDK v1

These answers come from the Node/TypeScript guide in Anthropic's mcp-builder skill, which addresses MCP (Model Context Protocol) servers already built on v1 of `@modelcontextprotocol/sdk`. New servers should follow the v2 guide.

**What does the official SDK provide?**
By the guide's account, four things: `McpServer` for initializing a server, `registerTool` for registering tools, integration with Zod schemas so that input is validated at runtime, and type-safe tool handler implementations.

**Can `inputSchema` be a JSON schema?**
No. It has to be a Zod schema object. Zod is the library that the guide uses for both runtime input validation and type safety.

**Which fields must a tool state explicitly?**
`title`, `description`, `inputSchema` and `annotations`. All parameters and return values should be typed explicitly as well.

**Where do schemas and types live in the project?**
Inside `src/`, Zod validation schemas go in `schemas/`, and type definitions and interfaces go in `types.ts`. Tool implementations sit in `tools/`, one file per domain, while `services/` holds API clients and shared utilities. `constants.ts` keeps shared values such as `API_URL` and `CHARACTER_LIMIT`, and `index.ts` is the main entry point that initializes `McpServer`.

**What does a handler return?**
In the guide's pattern it returns two fields built from one object:

```typescript
async ({ param }) => {
  const output = { result: `Processed: ${param}` };
  return {
    content: [{ type: "text", text: JSON.stringify(output) }],
    structuredContent: output // Modern pattern for structured data
  };
}
```

`content` carries the output serialized as text, and `structuredContent` carries the object unchanged. The guide calls the second field the modern pattern for structured data.